**Q: Our company already runs its models through Bedrock. Am I right that Claude in Office can be pointed there instead of at Anthropic's API?**

Yes. Anthropic's GitHub repository anthropics/financial-services includes a plugin for this called claude-for-msft-365-install, titled "Claude for Office — Direct Cloud Setup". It is admin tooling that configures the Claude Office add-in to call your organization's own cloud instead of Anthropic's API. Three kinds of destination are named: Vertex AI, Bedrock, or an LLM gateway. Bedrock is therefore one of the supported targets, and an organization that routes its traffic through Vertex AI or a gateway would use the same plugin. Once the plugin is installed, the admin begins configuration with the `/claude-for-msft-365-install:setup` command.